External keys of an organization are reached through two paths. On the collection path /v1/organizations/external_keys, POST adds a key and GET lists keys. On the ID path /v1/organizations/external_keys/{external_key_id}, GET reads a key, POST changes it and DELETE removes it. In the Anthropic Python SDK, adding, reading and changing give an `ExternalKey`, listing gives `SyncPageCursor[ExternalKey]`, and removing gives `ExternalKeyDeleteResponse`. The matching methods are `create`, `list`, `retrieve`, `update` and `delete` on `client.organization.external_keys`.

```python
# client: SDK client; params: request parameters
keys = client.organization.external_keys.list(**params)
result = client.organization.external_keys.delete(external_key_id)
```